Newfront's test of Claude used the insurance platform's twenty toughest customer questions about benefits and coverage. Co-founder and CTO Gordon Wintrob reported the outcome in Anthropic's case study, which does not name the Claude model version: "Without any changes to our system, Claude correctly handled twelve of our twenty toughest cases—questions that had stumped other AI models." He called the results "remarkable."